**`ComponentManager`: loading and watching templates**

`ComponentManager` is a TypeScript class in the UI state and components system specified for the claude-agent-sdk-demos email agent. Its `loadAllComponents()` method loads every component template, meaning the `ComponentTemplate` configuration that a component file exports, and resolves to an array of them. Its `watchComponents(onChange)` method provides hot reload on file changes, handing the list of templates to the callback.

```typescript
class ComponentManager {
  // Load all component templates
  loadAllComponents(): Promise<ComponentTemplate[]>;

  // Hot reload on file changes
  watchComponents(onChange: (components: ComponentTemplate[]) => void): void;
}
```